After a translation bureau's book-length sessions hit the history cap on its self-hosted Claude Managed Agents server, an engineer typed a much larger number into `limits.max_event_read_bytes`, the most bytes of one thread's events that the server reads into memory. The container itself got no extra memory.

That fix is risky, because raising only the setting can make the server run out of memory. The way to support longer sessions is to raise the container's memory limit. With the setting at its default of `0`, the read limit depends on that memory limit:

| Container memory limit | Event read limit |
| --- | --- |
| 6 GiB | 1 GiB |
| 10 GiB | 2 GiB |

The engineer returns the setting to `0`, gives the container 10 GiB, and confirms the result in the `event read limit` line of the startup log.